Two operations in Anthropic's Compliance API act on a single chat identified by `{claude_chat_id}`. "Get chat messages" retrieves the chat's message history and file metadata. "Delete chat" permanently deletes the chat together with all associated messages and files. That deletion is a destructive operation and cannot be undone.

```http
GET /v1/compliance/apps/chats/{claude_chat_id}/messages
DELETE /v1/compliance/apps/chats/{claude_chat_id}
```